**Cloud-run Claude sessions, three specific employees, transcripts needed. Which Compliance API path, and where do the IDs come from?**

Use the remote session endpoints, which return sessions that ran in the cloud in Anthropic-managed environments:

```
/v1/compliance/apps/sessions/remote
```

To narrow the remote session list to those three people, first get their user IDs from the List organization users endpoint, then filter the list with those IDs. If you skip the filter, you can list sessions organization-wide with no prerequisite. The remote family is read-only, works only for Claude Enterprise organizations, and needs a Compliance Access Key with `read:compliance_user_data`. It returns sessions from Cowork, Claude Tag, Claude Duet, and the new projects experience only, and coverage of some products is in beta.